References to roles and references to content fare differently when Ruby code moves to Claude API SDK v2 (API version `2026-10-21`). The `Role` enum modules remain in place. The nested constants `MessageParam::Content` and `BetaMessageParam::Content` do not. For a system message, point to `SystemMessageParam::Content` or the beta `BetaSystemMessageParam::Content`. For other messages, the new constants are `Anthropic::MessageContentParam` and, in beta, `Anthropic::Beta::BetaMessageContentParam`.